**Q: At what budget size should extended thinking requests stop being ordinary calls? Ours on Claude Haiku 4.5 are creeping upward.**

The threshold is 32,000 tokens. Extended thinking is the deprecated Claude mode in which `thinking.type` is `"enabled"` and `budget_tokens` sets a reasoning target. Once `budget_tokens` goes over 32,000, send the work through batch processing to avoid timeouts. A larger budget adds latency, so a request with a 40,000-token budget on Claude Haiku 4.5 belongs in a batch. The usual rule still holds at that size: the budget must be less than `max_tokens`.